A `while True` loop in a recycling company's deploy script has been polling for two hours, waiting for the check on a sorting-guide plugin to finish. The developer wonders what the official timeout is.

With the Plugins API, the time limit for a content scan that stays `processing` is the client's own choice, for example 15 minutes. He adds that limit so the loop ends, then handles the outcome in this order:

1. At the limit, the script does not upload the same files again.
2. It checks the scan again later.
3. If a later read shows a different result, such as `errored` or `completed` with `fail`, the script acts on that result instead.
4. If the scan is still `processing` after the limit has been reached several times, he contacts support.